**Restricting one account without restricting the others**

A security engineer at a game studio wants to restrict where Claude Code sessions can connect, while other accounts on the same Linux VM keep their access. The example nftables runner egress rule for the self-hosted Agent Proxy (public beta) sorts traffic by user: `meta skuid "claude" jump runner` sends the runner's user, `claude`, to a `runner` chain, and other users' traffic is accepted.

```text
chain runner {
  fib saddr type != local drop
  meta l4proto { tcp, udp } th dport 53 reject
  oif "lo" tcp dport 22 reject
  oif "lo" accept
  ip daddr <monitoring-range> tcp sport 8080 ct direction reply accept
  ip daddr <proxy-ip> tcp dport 8443 accept
  ip daddr @direct_api tcp dport 443 accept
  reject
}
```

The chain drops non-local source addresses, rejects DNS on TCP and UDP port 53 and SSH on loopback port 22, and accepts other loopback traffic. It permits health-port replies to monitoring, the proxy on TCP 8443 and addresses in the `direct_api` set on TCP 443. Everything else is rejected.